# Claude Code telemetry behind a gateway

Many organizations do not connect Claude Code straight to Anthropic. They place an LLM gateway in between, or point the tool at another address with the `ANTHROPIC_BASE_URL` variable. Neither arrangement changes the telemetry default. As long as a session uses the Anthropic API, Claude Code sends Anthropic operational telemetry by default, whichever of the three routes it takes: direct, gateway, or custom base URL.

The switch that turns telemetry off is the environment variable `DISABLE_TELEMETRY`. For one group of gateway users it is needed: when an organization uses customer-managed encryption keys and also sends Claude Code traffic through a gateway, those sessions need the variable set.

How the variable is delivered deserves attention in these setups. Managed settings are the settings an organization deploys to its developers, and they can arrive as server-managed settings from the claude.ai console or a gateway, through MDM (mobile device management), or as a `managed-settings.json` file on the machine. Some sessions skip the server-managed kind. This happens, for instance, when developers put a custom `ANTHROPIC_BASE_URL` in their shell or user settings. If server-managed settings are the only place where `DISABLE_TELEMETRY` appears, such sessions can keep sending telemetry.

An administrator closes that gap by also placing the variable, with the value `1`, in the `env` block of managed settings delivered by MDM or by file. That turns telemetry off on developers' machines.